**Channel instructions and false alarms in Claude Tag**

The **Channel instructions** field, found on a Slack channel's **Configure** page for Claude Tag, is where known false alarms are listed. Open the **Configure** page and enter the alerts that the team already treats as false alarms. Claude then skips them, which keeps them out of its checks when it watches dashboards and alert channels for an operations or on-call team.